**Skip reviews of Steward's own pushes** is a switch that makes Claude's Code Review skip commits pushed by PR Steward, the Claude Code feature that fixes GitHub pull requests. By default, each of those pushes can start a billed review, so the switch lowers the number of reviews paid for. The risk is that PR Steward's commits can merge unreviewed, because a required **Claude Code Review** check still passes. Before turning it on, require an approval after each push with branch rules. Organizations using Claude Approvals should also check whether their policy allows merges without human review.